Turning off the bundled `/claude-api` skill in Claude Code, whether in `skillOverrides` or with `disableBundledSkills`, also removes a feature that depends on it: the audit of instruction files such as CLAUDE.md. That audit runs through the skill and can't be used while it's disabled. An installation older than v2.1.283 lacks the audit as well. If `/doctor prompt-audit` isn't available, check the version and those two settings.